**Rust, Tokio and the version header on Amazon Bedrock**

Anthropic's Rust SDK gains Amazon Bedrock support through a Cargo feature named `bedrock`. A project enables that feature while adding the `anthropic` crate, and then adds `tokio` with two features of its own:

```bash
cargo add anthropic --features bedrock
cargo add tokio --features macros,rt-multi-thread
```

These commands belong to the setup for `bedrock-runtime`, one of two Bedrock endpoints that serve Claude. On `bedrock-runtime`, the APIs are `InvokeModel` and `Converse`, and streamed output arrives in AWS event-stream encoding. Its counterpart, `bedrock-mantle`, goes by the name Claude in Amazon Bedrock; it exposes the Messages API at `/anthropic/v1/messages` and streams with SSE.

Once the crates are in place, the next thing to settle is the API version, a dated identifier that the SDK sends with its requests. The latest Anthropic SDK defaults to `2026-10-21` and sends it through Bedrock too. The `bedrock-runtime` models numbered 4.6 or lower lack support for that version on Bedrock, so a request that carries it to one of them can come back with a 400 error.

The general advice for SDK callers of those models is to keep the SDK version already in use and pin it at the point of installation, so that a later install cannot upgrade it. Rust developers cannot follow that advice, because every release of the Rust SDK dates from API version `2026-10-21` onward. They override the version on the client: its `anthropic-version` header must be set to `bedrock-2023-05-31` for calls to models numbered 4.6 or lower. A Rust program that targets `global.anthropic.claude-opus-4-6-v1` (Claude Opus 4.6) falls in this group and needs the header.